**Decision guide: choosing a destination and sender in Common Room contact actions**

Once an audience is ready, the contact-actions skill in the Common Room plugin has Claude work out where the contacts go and who sends. The tool for this is commonroom_list_action_destinations, called for the chosen action with one of three kinds.

- `kind: provider` returns the connected providers. For a CRM export, the provider ID is itself the destination.
- `kind: destination` returns that provider's sequences, campaigns or call lists.
- `kind: sender` returns who can send.

**Is a sender required?** The skill's answer depends on the destination.

- Enrollment in Apollo, HubSpot, Groove, Nooks, Outreach, Salesloft or Gong needs one.
- Zoom Engage sends as the seller by default.
- A Salesloft AI email task needs the Salesloft user whose queue receives it.
- A HubSpot workflow takes no sender.
- An export_to_crm run to Salesloft or Outreach needs the Salesloft user or Outreach mailbox who will own the people.

**Should the sender be known before listing destinations?** For Gong, HubSpot, Outreach and Zoom Engage, it should be. Passing the sender when listing destinations makes personal flows and sequences appear.

**How many options should the seller see recommended?** Claude is told to recommend a single destination and to explain the reason for it.

**What if the workspace doesn't permit the action?** When the action category isn't allowed, Claude is instructed to stop. A workspace admin can allow the category under Settings > OAuth clients > Allowed actions.